A team running on Claude Mythos 5 is no longer on the current Mythos model, although Claude Mythos 5 keeps its Active (verification required) status. To learn what differs after an upgrade, the team can consult the migration guide that Anthropic publishes for this move. The destination of that migration, and the current Mythos model, is Claude Mythos 5.2.